**Q: My Zoom app already has the scope for updating a Zoom Phone common area. I believe changing the common area's PIN code falls under that same scope. Correct?**

Correct. In the granular OAuth scopes reference that ships with the partner-built Zoom plugin for Claude, in the anthropics/knowledge-work-plugins repository, "Update common area" and "Update common area pin code" are both listed with `phone:update:common_area:admin` or `phone:update:common_area:master`. No separate PIN scope appears in the Common Areas table. Deletion is a different matter: the reference lists "Delete a common area" under its own scope, `phone:delete:common_area:admin` or `phone:delete:common_area:master`, with `delete` in the place where the update scope has `update`.